**Q: I heard Rowan barely hallucinated during its beta. Is that accurate?**

That matches what Rocket Money reported. Across the beta of Rowan, its financial agent built on Claude, the team saw near-zero hallucinations, meaning cases of the model making something up. Chase Adams, Rocket Money's VP of AI Engineering, said, "We haven't had any meaningful hallucination patterns with our beta users so far." He added that when someone thinks they've found one, "it usually turns out to be a data problem under the hood, not the model making something up." Both his "so far" and his "usually" qualify the claim, which covers the beta period.